**Q: `budget_reached`, session idle, every message 400s. Retry with backoff?**

Retrying won't help. In Claude Managed Agents (beta), a session that is `idle` with `budget_reached` returns 400 for a `user.message` until you raise or remove the session's budget.

This matters for workflow runs because you control them through messages: you ask the agent to continue its runs or to stop them. Both requests are a `user.message`, so both are blocked, even the one that would end the work. Raise or remove the budget first, and then send the message asking the agent to stop or to continue.